A clear sense of the functionality a skill should support is the finishing point for the first stage of creating a Claude Code plugin skill. Getting there relies on concrete usage examples, which a user can supply or which can be generated and checked against user feedback. Work on an existing skill still benefits from this, and only usage patterns that are already clearly understood justify leaving it out. The plugin-dev plugin's skill-development skill, in anthropics/claude-plugins-official, sets this out as Step 1 of its Skill Creation Process.